A user who wants a research summary for a device or drug, without drafting a protocol yet, ends up with a markdown file at `waypoints/research_summary.md`. Claude is instructed to build it from the saved waypoint files once Step 1 finishes, show the key findings, and let the user either move on to the full protocol or leave. Only Steps 0 and 1 are executed on this path. It is called Research Only Mode, selected as option 1 in the clinical-trial-protocol skill of the anthropics/healthcare repository on GitHub.